**Rewriting a system prompt partway through a conversation**

Consider a hand-built agent loop that edits `system` between turns and keeps resending the model's earlier thinking blocks. On Claude Fable 5.2, the edit invalidates the thinking that already follows it, and a later request containing that thinking gets a 400 error. Altering `tools` or an earlier message has the same result. Histories managed by Claude Code, claude.ai, Claude Managed Agents or the Claude Agent SDK are unaffected, since the risk lies in code that builds `messages` itself. The mechanism behind the rejection is the prefix check, which each request undergoes.